**Four columns and two closing headings in oncall-kit's capability map**

For each on-call capability, a reader wants to know what it is, what serves it, whether a test of it worked, and any details worth keeping. The fictional run1-webshop example in anthropics/oncall-kit answers these in four table columns named Capability, Bound to, Probe result and Notes. Known shortfalls follow under a "Gaps" heading, and a statement about read-only access follows under "Access posture". This arrangement makes up the example's `STACK.md`.